Eight nonstandard keywords share a placement rule in Claude structured outputs schemas: `example`, and Pydantic's `ge`, `gt`, `le`, `lt`, `multiple_of`, `max_digits`, and `decimal_places`. The Claude API returns a 400 error for them only when they sit on an object or next to `anyOf` or `$ref`. On a plain number, as here, the keyword is accepted but not enforced:

```json
{ "type": "number", "decimal_places": 2 }
```

The value can still have more than two decimal places. The rule covers JSON outputs and strict tool use, and some rules differ on Claude 5.5 and earlier models.